Rafael, a cloud engineer, finds that checking his AWS identity through Claude Code works, while other STS and IAM calls are refused. He has Bash sandboxing on, which runs Claude's shell commands in a restricted sandbox. The sandbox network proxy gives this reason:

```
For AWS STS and IAM the sandbox signs only GetCallerIdentity, because other calls can return credentials it cannot mask
```

To allow other STS and IAM calls, he adds the STS or IAM host named in the message to the `injectHosts` list on the access key ID's `sandbox.credentials.envVars` entry. That list replaces the default of every allowed host, so he also includes the other hosts that the access key needs, such as `*.amazonaws.com`.

If managed settings mask the access key ID, Rafael can't make this change himself, and an admin needs to add the host.